One rule scoped `org:admin` or `workspace:manage_tunnels` is enough to put its issuer out of reach for updates by OAuth callers of the Claude Admin API, even when that issuer also backs workspace-scoped rules. In Workload Identity Federation (WIF), such callers can update an issuer, the registration of an OIDC identity provider, only if no rule it backs has an `oauth_scope` outside `workspace:developer` and `workspace:inference`. The suggested arrangement is to register a separate issuer just for the bootstrap rule.